When T-Mobile investigates a customer issue, Claude-powered agents can search the company's systems and code for the root cause, locate the error, and draft a fix. The proposal goes to the developer who owns the affected code, and it does not ship until an engineer has reviewed and approved it. Anthropic's article of December 17, 2026 identified this AI-powered investigation system as MIRA.